"At least once" and "best effort" are two rules for how the Claude API delivers OpenTelemetry spans to a destination, the OTLP endpoint of an observability platform. At least once means that a destination can receive the same span more than once, and the trace ID together with the span ID is what removes the duplicates. Best effort means that a span can be lost before delivery, and the API can't send a lost span again.